The stateless core is the central change in MCP 2026-07-28, the Model Context Protocol spec released on July 28, 2026. It shifts MCP from a bidirectional stateful protocol to a request/response model. As a result, MCP servers can be deployed on serverless and edge infrastructure. Anthropic says the change simplifies building MCP servers for Claude and scaling their usage as they grow in adoption.